Aisha has a habit in Claude Code: she starts each pairing session at normal speed, works for an hour, grows impatient, and only then turns on quicker responses. She assumes that waiting saves money.

The timing matters for fast mode, the configuration that makes supported Opus and Fable models up to 2.5x faster at a higher cost per token. For the best cost efficiency, it should be enabled at the start of a session rather than switched on mid-conversation. The first time fast mode is enabled in a conversation, the conversation so far is billed as a cache write at fast mode pricing, and that charge is smallest at the start.

When Aisha knows that a session will involve rapid iteration or live debugging, she runs `/fast` before her first prompt, presses Space to toggle it on and presses Enter to confirm.